**Why a middleware exception can turn into a retry in anthropic-sdk-python**

An exception raised mid-request in Anthropic's Python SDK is wrapped by the send loop as `APIConnectionError`, and then retried, unless it derives from the SDK's root error class. This applies to errors from middleware, transports, auth flows and credential providers alike. To keep such errors from being wrapped, the repository's CLAUDE.md contributor guide says that everything raised while a request is in flight derives from `AnthropicError`.